**Annotated example: one marketplace record, line by line**

The Plugins API for Claude Enterprise represents a plugin marketplace like this:

```json
{
  "type": "plugin_marketplace",
  "id": "marketplace_01VbNcMxZaSdFgHjKlQwErTy",
  "name": "engineering-tools",
  "owner": { "type": "organization" },
  "source": "github",
  "sync_status": "success",
  "last_sync_ended_at": "2026-09-10T22:15:03Z",
  "last_sync_read_sha": "9fceb02d0ae598e95dc970b74767f19372d61af8",
  "default_installation_preference": "available",
  "created_at": "2026-06-12T08:45:00Z"
}
```

*Identity.* The marketplace will be called `engineering-tools` for as long as it exists. Its `owner` is written in the same shape that plugin objects use, and here it is the organization.

*Origin.* `github` is one of four possible sources, beside `manual`, `gitlab` and `public_git`. This record came into being in claude.ai, where marketplaces are created, linked to repositories and deleted. None of those three actions is available through the API.

*Synchronization.* `success` describes only the most recent run. A later read might show `in_progress`, or one of `failed_content`, `failed_transient`, `failed_auth` and `failed_limits`. Before any attempt, the value was `null`.

*Default.* Each plugin in this marketplace that has no organization-wide setting of its own is treated as `available`. Had nobody ever set a default, the field would say `not_available`, and on a member's personal marketplace it would be `null`. This default is the one marketplace property that the API can set, and only for an organization marketplace.

Reading the record requires an Enterprise Admin API key with the `read:plugins` scope.